**Q: Contractor here, no Claude Console login. The TypeScript `AnthropicGoogleCloud` client throws an error and I only have the Google Cloud project ID. What am I missing?**

Probably the workspace ID. On Claude Models on Google Cloud (Anthropic managed), the beta SDK client raises an error when it has neither a workspace ID nor a base URL. The workspace ID starts with `wrkspc_` and goes in `ANTHROPIC_GOOGLE_CLOUD_WORKSPACE_ID`. It is listed in the Claude Console under Settings > Workspaces, so without Console access you have to ask someone who has it to look it up for you.

```bash
export ANTHROPIC_GOOGLE_CLOUD_WORKSPACE_ID="wrkspc_..."
```

The requirement is lifted if you set a base URL in `ANTHROPIC_GOOGLE_CLOUD_BASE_URL`. Organization-level routes (`/v1/organizations/` paths) and user profile routes (`/v1/user_profiles`) don't need the workspace ID.